Session files have volumes of their own in self-hosted Claude Managed Agents on Docker Compose (a stack for development, not production), so erasing them for good is a separate step. Delete the database first with `docker compose down --remove-orphans -v`. Then list the volumes by label and remove them:

```bash
docker volume rm $(docker volume ls -q --filter label=cma-server.project=cma-server)
```

If you named the Compose project yourself, that name replaces the `cma-server` that follows `project=`, and it also has to be exported as `COMPOSE_PROJECT_NAME`; otherwise a different stack may lose its data. The label doing the selecting is `cma-server.project=cma-server`.